The Claude Code team rewrote its norms in four areas after it made agentic coding its default way of working: planning, context gathering, code review and team makeup. Fiona Fung, Director of Engineering for Claude Code and Claude Cowork, explained at Code w/ Claude SF 2026 that many existing processes had stopped working. In her view, processes are put in place to close a gap or make something work better, but they rarely go away on their own once that gap no longer exists.